**I thought plugin skills were fixed. I keep giving /review the same corrections. Am I stuck repeating them?**

They aren't fixed. In Claude Cowork, a plugin skill such as `/review` from the Commercial Legal plugin is a starting point. You have two options: customize the skill with your own practices and expertise, or save what you've done in a task as a skill of your own. Both happen through conversation. After working through an NDA with your corrections, ask:

```
Make what we've done in this task so far into a skill, or edit the /review skill with my feedback.
```

This takes a few minutes of conversation, and from then on the skill runs with your standards.